To see where applicants stand in the hiring pipeline, or to set up a new goal or milestone and revise an existing one, a user can ask Claude, provided BambooHR has been connected. Reviewing applicants and creating or updating goals and milestones are both among the capabilities set out on BambooHR's page in the Claude marketplace.